**Sending a saved report to Claude's file storage from Ruby**

A quarterly report sits in the working directory as `q3-report.pdf`, and the goal is to store it with the Claude Files API. In the Anthropic Ruby SDK (1.64.0 or later, no beta header), you describe its location and its media type, then hand that description to the upload method:

```ruby
require "pathname"

part = Anthropic::FilePart.new(Pathname("q3-report.pdf"), content_type: "application/pdf")
file = client.files.upload(file: part)
```

The location is expressed as a `Pathname`, which is why the `require` line comes first, and the wrapper that pairs it with `content_type` is `Anthropic::FilePart`.